# Worked exercise: an inventory of data and bills under EFS

A team runs a report generator on Claude Platform and plans to move it to a workspace configured for Enterprise Frontier Safeguards (EFS), the beta Zero Data Retention (ZDR) offering for eligible organizations that use Claude's most capable models. The team lists each piece of data that the application produces and marks whether EFS covers it.

| Item | Covered by EFS? |
|---|---|
| Messages API requests, to any model | Yes |
| Spreadsheets uploaded with the Files API | No |
| Code execution containers used during a Messages API request | No |
| Batch API results from the nightly run | No |
| Claude Managed Agents sessions | No |

A single rule explains all four "No" rows. When a Claude Platform feature stores data for its own use, that data sits outside EFS, and being triggered from within a Messages API request does not bring it in.

Next, someone proposes skipping the bucket and leaving the workspace on Anthropic-managed storage. That would take the workspace off EFS entirely. On Anthropic-managed storage, Anthropic holds encrypted copies of the workspace's prompts and responses, whereas EFS requires a bucket in the customer's own cloud account.

The bucket is also where the cost shows up. Anthropic bills nothing for EFS, and API pricing, rate limits and model behavior stay as they were. The team's cloud provider charges for the bucket in its normal way, counting storage along with reads, writes and data egress. The team therefore adds one storage line to its cloud estimate and leaves its Claude API estimate alone.